Connecting Claude Desktop on 3P (third-party) to a gateway involves several managed-configuration keys in the Connection category. The gateway's base URL is entered in `inferenceGatewayBaseUrl`, its auth scheme in `inferenceGatewayAuthScheme`, and its API key in `inferenceGatewayApiKey`, which has no Admin Console badge. Server-side Auto mode checks are set under `inferenceGatewayAutoModeServerChecks`. For the stream idle timeout, the key to use is `inferenceStreamIdleTimeoutSec`, whose name lacks the `inferenceGateway` prefix.